Once a connection is made, streaming media from a Zoom meeting, a webinar or a Video SDK session follows one identical protocol, so the differences lie in setup. One of them is the kind of app and its credentials. According to the RTMS lifecycle document in the partner-built Zoom plugin for Claude, SDK Key/Secret goes with a Video SDK App for Video SDK sessions, while OAuth goes with a General App, the type used for both Meetings and Webinars.